Sofia listed a plugin for her helpdesk product in Anthropic's directory. Her remote MCP server exposes a dozen tools, and she wants to know which ones people call and whether the server is healthy. The plugin's **Usage** tab doesn't split things by tool, so she has been tallying requests from her own logs.

Submitting the server as an MCP connector solves this. An MCP connector is the directory's listing type for a single remote MCP server, submitted by URL in the developer portal at claude.ai/directory/manage. It brings her organization the connector's dashboard, which shows the server's health along with usage by tool, the breakdown missing from a plugin's **Usage** tab. Her organization also gets the connector's listing itself, where Sofia edits its details and its authentication configuration. To begin, she selects **Submit new** and chooses **MCP connector**.